**So `inline_agents` in the Anthropic Terraform provider isn't a true/false flag? It looks like I pick an empty object instead.**

That's right. On the `anthropic_beta_agent` resource, `inline_agents` is an attributes object, and you set it through the optional nested attributes `disabled` or `enabled`. Both are empty blocks with no fields, written as `{}`. The shape is the same in both places it appears under `multiagent.multiagent_20261001`: in `subagents.enabled`, where it covers inline agents defined when spawning session threads, and in `workflows.enabled`, where it covers inline agents defined by a workflow run's plan. This example allows the first and disables the second:

```terraform
multiagent = {
  multiagent_20261001 = {
    subagents = { enabled = { inline_agents = { enabled = {} } } }
    workflows = { enabled = { inline_agents = { disabled = {} } } }
  }
}
```